**Will breakdown-to-next-report dump the raw YAML of the downtime record into my chat? And does it sign approvals with my account name?**

Neither. The skill, part of the Claude for Manufacturing plugin, gives Claude three rules drawn from `../../shared/replies.md`. First, a record handed on to another skill is saved and summarised, and is never pasted as raw YAML. Second, memory blocks are written wherever the plant's memory lives. Third, the name on an approval has to be asked for, and is never taken from the account. For the downtime record that passes from `breakdown-diagnosis` to `daily-production-report`, you should therefore expect a summary in the reply while the record itself is saved.